An attached read/write workspace folder in Claude Desktop on third-party (3P) is a local folder that the user added to a session and that isn't marked read-only. Within it, the agent can read and write the files that the user's OS account can reach. In the Claude tab, Claude Desktop blocks a set of protected locations, such as `~/.ssh`. That set doesn't include every file that holds credentials.